An engineer at a podcast transcription startup suspects that an old show-notes script never moved to the team's dedicated project space and still runs in the catch-all one that came with the organization. On Claude Platform that catch-all is the default workspace, which every organization has. The script's logs show a value from the `anthropic-workspace-id` response header, `wrkspc_01JwQvzr7rXLA5AGx3HKfFUJ`, but the default workspace has a `wrkspc_` ID like any other, so the prefix settles nothing.

Get Workspace, an Admin API endpoint, settles it. The engineer passes the logged ID to Get Workspace, authenticating with an Admin API key, and reads the name in the result. The default workspace comes back with `"name": "Default"`. That name is a dependable signal because the default workspace cannot be renamed. Seeing it confirms that the script is still running there.